**Q: I'm new to the Claude API. My response came back with `stop_reason` set to `"tool_use"`. Did Claude run my tool already, or is something broken?**

Nothing is broken, and the tool has not run yet. A `stop_reason` of `"tool_use"` means Claude has decided to use a tool and has sent you a request for it. A reference answer in the Claude Cookbook's guide on retrieval augmented generation (July 2024) describes what your code does next:

1. Extract the tool name and the tool input from Claude's request.
2. Execute the tool code client-side, meaning in your own application.
3. Send the result back to Claude in a `tool_result` content block.

In this workflow Claude chooses the tool and supplies its input, while running it is your job.